For a chemistry homework site, a Python developer has two requirements: answers appear progressively, and a question that the model declines gets a second chance elsewhere without extra retry code.

A single streaming call with server-side fallback covers both. This beta feature, offered on the Claude API and on Claude Models on Google Cloud (Anthropic managed), retries a refused request on another model inside the same API call. With the Python SDK and `claude-opus-5-6`:

```python
import anthropic

client = anthropic.Anthropic()

stream = client.beta.messages.create(
    model="claude-opus-5-6",
    max_tokens=1024,
    fallbacks="default",
    messages=[
        {"role": "user", "content": "Why is bleach never mixed with ammonia?"},
    ],
    betas=["server-side-fallback-2026-07-01"],
    stream=True,
)

for event in stream:
    print(event.type)
```

The method lives under `client.beta`. `fallbacks="default"` requests the fallback, `betas` carries the beta header value, and `stream=True` returns events to iterate over. The retry can still end with the stop reason `refusal`, in which case the site discards the streamed text.